After updating his Mac, Julian pressed Cmd+Esc in VS Code to jump to Claude, and the shortcut no longer behaved as he expected. He is a front-end developer who dislikes reaching for the mouse, yet he had started clicking over to Claude dozens of times a day.

The cause is the operating system: recent versions of macOS take Cmd+Esc for Game Overlay. Claude Code 2.1.359, released on January 5, 2027, responded by adding Ctrl+Esc to focus Claude in VS Code on macOS. Julian presses Ctrl+Esc, with the Control key in place of the Command key, and focus moves to Claude. The addition is specific to Claude Code in VS Code on macOS, where the conflict with Game Overlay arises.